# Runbook: SPIRE registration when Claude API pods spread across nodes

**Applies to:** Kubernetes pods that authenticate to the Claude API through Workload Identity Federation with SPIRE-issued JWT-SVIDs (signed identity tokens).

**Trigger:** A deployment tested on one node is about to run across the whole cluster.

## Step 1: Find out whether an entry exists

SPIRE identifies a workload through a registration entry, which links runtime selectors to a SPIFFE ID. Every workload that calls the Claude API needs one. A workload that is already registered keeps the SPIFFE ID it has. Record that ID, because the Anthropic federation rule uses it as `subject_prefix`.

## Step 2: Look at the entry's parent

A single-node entry for service account `worker` in namespace `inference` is created like this:

```bash
# NODE_UID comes from:
#   kubectl get node <node-name> -o jsonpath='{.metadata.uid}'
spire-server entry create \
  -spiffeID spiffe://prod.example.com/ns/inference/sa/worker \
  -parentID spiffe://prod.example.com/spire/agent/k8s_psat/prod-cluster/NODE_UID \
  -selector k8s:ns:inference \
  -selector k8s:sa:worker
```

The selectors name the namespace and the Kubernetes service account, which is the typical pair for a pod. The `-parentID` value is the auto-generated ID of the agent on one particular node, so this entry is tied to that node.

## Step 3: Widen the registration

For cluster-wide coverage, make a node alias the entry's parent. An entry parented to a node alias matches workloads on every node.

## Step 4: Choose how entries are managed from now on

If the cluster runs spire-controller-manager, entries can be declared with the `ClusterSPIFFEID` custom resource, with no need to call `spire-server entry create` directly. The resource is an option for clusters that run that controller. On other clusters, keep using the command above.